**Building an ops dashboard: what HTTP routes does it need?**

*It should show the backlog for our self-hosted Claude Managed Agents environment and have a button that ends a session.*

Two routes do those jobs in the beta. The backlog view reads the queue state:

```
GET /v1/environments/{environment_id}/work/stats
```

The button asks the worker handling a specific session to shut it down:

```
POST /v1/environments/{environment_id}/work/{work_id}/stop
```

Both calls belong in monitoring or operations tooling like yours, authenticated with your organization API key and run from outside the worker host. The dashboard has no part in claiming work or keeping it alive. The worker helpers run that claim and keep-alive loop, so you don't call those endpoints directly.